A crossword publisher has Claude Managed Agents draft clue sets, and editors want a message when a session goes idle. The backend is Python with Flask, and the developer is unsure what order the steps belong in.

A Managed Agents webhook receiver is one POST route with four steps. It verifies the delivery with `client.beta.webhooks.unwrap()` and answers 400 on an exception. It skips any `event.id` already seen, because retries repeat that ID. It dispatches on `data.type`, fetching the resource since payloads hold only the type and IDs. Finally it returns 204.

```python
import anthropic
from flask import Flask, request

client = anthropic.Anthropic()  # reads ANTHROPIC_WEBHOOK_SIGNING_KEY from env
app = Flask(__name__)
seen_event_ids = set()


@app.route("/webhook", methods=["POST"])
def webhook():
    try:
        event = client.beta.webhooks.unwrap(
            request.get_data(as_text=True),
            headers=dict(request.headers),
        )
    except Exception:
        return "invalid signature", 400

    if event.id in seen_event_ids:
        return "", 204
    seen_event_ids.add(event.id)

    data = event.data
    match data.type:
        case "session.status_idled":
            session = client.beta.sessions.retrieve(data.session_id)
            notify_user(session)

    return "", 204
```

`notify_user` is the publisher's own function for messaging editors.